**Q: Does Claude's Shopify plugin have any tools for the shop itself, as opposed to products or orders?**

It has two. The Shopify plugin listed in the Claude marketplace includes `get-shop-info` and `switch-shop`. As the names indicate, the first is for getting information about the shop and the second is for switching shops. Both names are written in lowercase with hyphens. They are the shop-level entries among the plugin's 24 tools. The other 22 deal with products, collections, orders, customers, inventory, discounts, analytics, images and GraphQL, with names such as `get-product`, `list-orders` and `set-inventory`.